**Worked Example: Following Up Late Invoices with Invoices & Payments for GoHighLevel**

This example follows a shop owner who bills through GoHighLevel and has added MakeBox's Invoices & Payments for GoHighLevel plugin to Claude. Four of the plugin's skills, which are named tasks, come into play. Their behavior is given as the plugin's listing describes it.

The owner begins by asking, "Who owes me?" That question matches check-unpaid-invoices, which shows unpaid and overdue invoices in GoHighLevel, arranged by customer and by how late they are, with totals.

One customer on the list handed over part of the balance by check last week. The owner says so, and record-payment applies. This skill notes on the GoHighLevel invoice that the customer already paid outside of it. It handles full and partial amounts, and it covers cash, check, bank transfer and payment on another terminal.

For the remaining late invoices, the owner asks to send reminders. The remind-about-invoices skill writes a separate reminder for each late invoice, matched to how late that invoice is and to what the customer has already said. The messages go out from GoHighLevel by SMS or email after the owner approves them.

At the end of the month the owner asks, "How much did we get?" The review-payments skill answers with the money that came in through GoHighLevel in that period. It also shows refunds, failed payments, the biggest customers and the state of subscriptions.